A user who only asks why their Claude API application is slow, or where to read about a speedup, keeps their project files untouched. Saying "change nothing" has the same effect, and so does starting the workflow with no request text at all. Any code change that looks useful is presented as a described diff awaiting a yes. This is how the claude-api skill's `/claude-api latency-optimize` subcommand responds when no changes were requested.